Each ship of a small cruise line carries its own kubeadm cluster, where Claude writes the daily activity program. All of them report the issuer URL `https://kubernetes.default.svc.cluster.local`, so the developer plans to paste every ship's keys into a single registration.

In Workload Identity Federation (WIF), that registration is a federation issuer, and pasted keys are the `inline` JWKS source. An inline-JWKS issuer should cover one cluster. When several clusters share an issuer URL, each cluster's JWKS is registered as a federation issuer of its own. The developer runs `kubectl get --raw /openid/v1/jwks` on each ship and uses the contents of the `keys` array, without its wrapper:

```json
{
  "name": "ship-one-k8s",
  "issuer_url": "https://kubernetes.default.svc.cluster.local",
  "jwks": {
    "type": "inline",
    "keys": [{ "kty": "RSA", "kid": "...", "n": "...", "e": "AQAB" }]
  }
}
```

Each ship's federation rules are then bound, through `issuer_id`, to that ship's issuer only.